A `data` entry in the example 200 response of the Claude API's List Workspaces For Service Account endpoint (`GET /v1/organizations/service_accounts/{service_account_id}/workspaces`) contains six fields: `created_by_actor_id`, `implicit`, `service_account_id`, `type`, `workspace_id` and `workspace_role`. The `type` field has the value `"service_account_workspace_member"`. The entry, which describes one workspace membership of the service account, looks like this:

```json
{
  "created_by_actor_id": "created_by_actor_id",
  "implicit": true,
  "service_account_id": "service_account_id",
  "type": "service_account_workspace_member",
  "workspace_id": "workspace_id",
  "workspace_role": "workspace_admin"
}
```